**Why is the field name in one block and the value in another?**

*I asked for "field: value" lines with citations enabled. Is this fragmented `content` array a bug?*

It is a normal shape. In a cited Claude API response, here for a request to `claude-opus-5-6`, uncited and cited `text` blocks can alternate. Outlined, with the citation objects omitted:

```text
{"type": "text", "text": "grass_color: "}
{"type": "text", "text": "green", "citations": [...]}
{"type": "text", "text": "\nsky_color: "}
{"type": "text", "text": "blue", "citations": [...]}
```

The labels carry no citations, the values do, and the newline sits at the front of the third block. Do not hard-code this layout, though. A cited block can contain only the value, as shown, or a complete line with its label, and your parser needs to accept both.